Getting an organization's MCP allowlist and denylist to cover servers users add to Claude Desktop (v5.1231.0 or later) takes two steps, and both are needed. First, put `allowedMcpServers`, `deniedMcpServers` and `allowManagedMcpServersOnly` in whichever managed settings source ranks highest, because Claude Desktop ignores these keys in a gateway policy or a `policyHelper`. Second, match each server correctly. Denying accepts a command or a name, meaning a `serverCommand` or `serverName` entry. Allowing needs `serverCommand`, unless the allowlist has none of those, in which case `serverName` is enough.